**Unrequested review agents appearing in coding sessions**

If a coding agent begins launching subagents to check what it just produced, and session costs rise after a move from Claude Fable 5.1, the new model may be the reason. Subagent work can be a large share of what a session costs. Anthropic saw this self-review in an agentic coding product at higher effort levels such as `xhigh` and `max`. The model that did it was Claude Fable 5.2, while Claude Fable 5.1 did not on those same tasks.